A Model Context Protocol (MCP) client that wants to hear when a server's available prompt templates change opens a `subscriptions/listen` stream with `promptsListChanged: true`. Under specification version 2026-07-28, a server that declared `listChanged` in its `prompts` capability SHOULD then notify that client of changes. The message is `notifications/prompts/list_changed`, and the specification's example includes `io.modelcontextprotocol/subscriptionId` with the value "listen-1":

```json
{"jsonrpc": "2.0", "method": "notifications/prompts/list_changed", "params": {"_meta": {"io.modelcontextprotocol/subscriptionId": "listen-1"}}}
```